**Stating units when Claude extracts numbers from an image**

A plain integer such as 30 carries no unit, and a nutrition label mixes grams with milligrams. The Claude Cookbook's vision-with-tools recipe, written in Python for the Claude API, spells out the unit and the per-serving basis in the text attached to each tool field. Two fields show the contrast:

```python
"cholesterol": {"type": "integer", "description": "The amount of cholesterol in milligrams per serving"},
"total_carbs": {"type": "integer", "description": "The amount of total carbohydrates in grams per serving"},
```

Fat and protein are likewise given in grams per serving, and calories as a count per serving. This wording sits in the property `description` strings of the `print_nutrition_info` tool.